**Q: What do I need before I can use the Motley AI plugin? I'd like to have a look around first, and I don't have a database ready to hook up yet.**

You need a Motley account, which is required to use the Motley AI plugin listed in the Claude marketplace. A database of your own isn't necessary for trying it. There are two options: connect your own database, or try Motley with demo data. The plugin lets you query business data through a semantic layer of shared metric definitions, and build dashboards, reports and automations from live data. Its listing says that Motley reads only the data sources your organization connects.